Kotlin's `check` appears twice in `joinVideoSession`, the Android join example in the Video SDK skill of the partner-built Zoom plugin (anthropics/knowledge-work-plugins). Each use tests the `isSuccess` property of a result before the function moves on. The first follows SDK initialization and carries the message "SDK init failed"; the second follows the join and carries the message "Join failed".

```kotlin
val initResult = videoSdk.initialize(initParams)
check(initResult.isSuccess) { "SDK init failed" }

val joinResult = videoSdk.joinSession(
  sessionName = sessionName,
  userName = userName,
  token = token
)
check(joinResult.isSuccess) { "Join failed" }
```